**Telling two kinds of context loss apart**

An agent built on the Claude API can lose earlier tool output in two distinct ways. In one case the whole result has disappeared from the context, and the content comes back only if the agent calls the tool again. In the other case the gist is still available, compressed into a summary, while exact wording and fine detail have been lost. The all-or-nothing removal is the work of tool-result clearing. The lossy compression that retains substance is the work of compaction.